`model_context_window_exceeded` marks a Messages API response from Claude Sonnet 5.6 that ended because it filled the context window. It is a stop reason, the value that explains why a response ended. When an application migrates from Claude Sonnet 4, this value has to be added to the code that handles stop reasons. The Claude Sonnet 4 migration steps also cover earlier Sonnet models, so a project starting from Claude Sonnet 3.7 makes the same addition.